**Did running the test page cancel our connector review?**

*Q: Our open connector review request got canceled this week. A teammate blames me for clicking Test again on the claude.ai test page. Someone else changed the OAuth app around the same time. Which one is the trigger?*

Look at the app change. For sign-up from your connector (the beta **Continue with Claude** dialog box in Claude), an open connector review request is canceled when a change to the OAuth app starts a review of that app. Testing doesn't start a review, so your clicks on **Test again** don't fit that cause.

If the change did start a review, the connectors in the request have returned to **Test link only** or **Not approved**. Request the connector review again after the app's review ends.